File-sourced `document` content blocks are limited to 100 in the `initial_events` of a Claude Managed Agents (beta) session create request. The count runs across the whole list of seeding events rather than per event, and going over it returns a 400 status. A separate limit concerns bytes: when the request body is larger than 32 MB, the request is rejected with a 413 status instead.